The advisor tool is a beta feature of the Claude API that turns on the advisor strategy, in which a smaller executor model runs the loop and consults a frontier model on demand. You enable it by adding the tool to your request. On Claude Managed Agents, the corresponding step is to give the session an advisor. Claude Code can also escalate hard decisions with the advisor tool.